An agent that read a Glean search result and relied on it reports a positive signal, and one that opened or considered a result but rejected it reports a negative one. In Anthropic's enterprise-search skill (claude-tag-plugins repository), the useful case is expressed with `UPVOTE`, `CLICK` or `VIEW`, and the not-useful case with `DOWNVOTE` or `DISMISS`. Each of these is an `event` value posted to the Glean feedback endpoint, `/rest/api/v1/feedback`, which lets the ranker learn.